The Claude Console analytics dashboard for Claude Code sits at platform.claude.com/claude-code and serves API customers. It includes usage metrics, spend tracking and team insights. It is a separate dashboard from the one at claude.ai/analytics/claude-code, which is for organizations on Claude for Teams and Claude for Enterprise plans. The Developer, Billing, Admin, Owner and Primary Owner roles can open the Console dashboard.